The `linkedin-ads-action-plan` skill belongs to the LinkedIn Ads Optimizer – Automations.app plugin in the Claude marketplace. It takes a LinkedIn Ads audit and translates it into an action plan that is ranked by evidence and is read-only. The plan it produces includes practical tests, owners and expected checks.